Getting JSON that matches a schema from Claude Fable 5.2 takes one of two routes, outside organizations that use customer-managed encryption keys. The first keeps `tool_choice: {"type": "auto"}` and sets `strict: true`, which is strict tool use. The second is JSON outputs. Requiring a tool call is not a working route: Claude Fable 5.2 rejects both `tool_choice: {"type": "any"}` and `tool_choice: {"type": "tool", "name": "..."}` with a 400 `invalid_request_error`. Those two settings make up forced tool use, which this model doesn't support.